**Server and skill: comparing the two parts of the PrivCo Data plugin**

The PrivCo Data plugin for Claude contains two components with different jobs. One is an MCP (Model Context Protocol) server, a program that exposes tools for Claude to call. The other is a skill, which is guidance that tells Claude how to carry out a type of task.

| | Privco Data MCP | privco-mcp-search |
|---|---|---|
| Kind of component | MCP server | Skill |
| What it contributes | The PrivCo MCP tools | Instructions for using those tools correctly |
| Subject matter | Company, people, funding and deal search; profiles; financials; contacts | Company, people and funding queries |
| Distinguishing detail | Runs on the user's computer | Covers non-obvious filter semantics |

Privco Data MCP is the part that executes, and it does so on the user's computer. The plugin's 17 MCP tools let Claude search for companies, people, funding and deals, and they extend to profiles, financials and contacts.

By contrast, privco-mcp-search is about correct use. It refers to the tools by this naming pattern, in which the asterisk stands for an individual tool's name:

```
mcp__privco-data-mcp__*
```

Its stated scope is company, people and funding queries. Within that scope it addresses filter behavior that is not obvious, and three of the points it covers are the use of the full state name, the distinction between industry and keyword, and the sorting enum. An enum is a fixed list of permitted values.